`"@zoom/react-native-videosdk": "../"` is a local relative dependency that a React Native project copied from the Zoom Video SDK sources should not keep, unless the parent package exists at that exact location. The warning comes from the setup guide of the Zoom plugin, a partner-built plugin in Anthropic's knowledge-work-plugins repository. The guide says to pin or install a concrete version instead, for example `@zoom/react-native-videosdk@2.4.5`, to avoid Metro resolution failures.